**Runbook: separating the two Amazon Bedrock lookup failures**

*Scope:* a self-hosted Claude Managed Agents server with `inference.provider` set to `bedrock`. *Trigger:* saving an agent that names a model newer than the server's release returns `model is not supported`.

The server normally finds newer models in Bedrock's model list. The goal of this runbook is to determine whether reading the list failed or the model appears there under another ID.

1. **Test the list path.** Confirm the list permissions and the value of `inference.list_models`. If either prevents the server from reading the list, correct it or go to step 3.
2. **Compare IDs.** When the list is readable, look at the IDs of the model's inference profiles and compare them with the `model_id_prefix` in the server's settings. If no profile ID starts with that prefix, Bedrock is listing the model under another ID. Map the model ID and skip to step 5.
3. **Work without the list.** Add a model entry, a per-model entry in the server's settings. This lets the server use the model when it cannot read the list, and it works the same way under the `anthropic` provider.
4. **Complete the entry.** Set `effort_default`. An entry that omits it can leave the model with an earlier model's default effort level. Read up on `system_message_supported` as well before turning on `system.message` events, which are off by default for a newer model.
5. **Restart the servers** if any setting changed, then save the agent again.